Priya maintains a logistics company's web platform. An automated reviewer already checks her team's pull requests for the usual security holes, but she wants it to also look for weaknesses particular to her organization's software.

The Claude Code Security Reviewer, a GitHub Action from the repository anthropics/claude-code-security-review that uses Claude to analyze code changes for vulnerabilities, has an input for this: `custom-security-scan-instructions`. It adds organization-specific vulnerability categories to the categories that Claude checks in the security audit. Priya writes her categories in a text file and gives the input that file's path:

```yaml
- uses: anthropics/claude-code-security-review@main
  with:
    custom-security-scan-instructions: .github/custom-security-categories.txt
```

The default scan covers common problems such as SQL injection, XSS and authentication issues, and the input extends that list. The repository's README recommends using the Claude Security plugin's GitHub Action instead of this action.